**Q: I just inherited admin duties for our Claude Platform account. Is there anything programmatic for the management side, or is the API only for talking to models?**

There is more than model calls. For administration and governance, Claude Platform provides three APIs:

- the Admin API
- the Usage and Cost Analytics API
- the Compliance API

These are distinct from the Messages API, which applications use to send requests to Claude. As the new administrator, those three names are your starting points, and the Usage and Cost Analytics API is the one whose subject is usage and cost.